**I've heard the legal plugin's topic brief tells you what it couldn't find, not just what it found. True?**

True. The Topic Brief template of the `/brief` skill in Anthropic's legal plugin (anthropics/knowledge-work-plugins) has a section called Gaps for missing information and sources that were not available. It is the sixth of seven sections in the output of `/brief topic [query]`.

The brief opens with Summary, a 2-3 sentence executive summary, followed by Background. Current State gives the organization's current position or approach, based on available documents. Key Considerations and Internal Precedent come next, then Gaps, and the brief closes with Recommended Next Steps.